Standard, open-source tools were all that the Claude models of January 2026 needed to succeed at multistage attacks on networks containing dozens of hosts, Anthropic reported. The finding describes the models that were current when it was published on January 16, 2026. It comes from Anthropic's article "AI models on realistic cyber ranges."